**I'm new to the Claude API. How do I tell whether my project needs tool use at all?**

Ask whether the task requires anything Claude cannot accomplish with text alone. Tool use, where Claude emits a structured request and your code or Anthropic's servers run the operation, suits four kinds of need. The first is an action with side effects, like sending an email. The second is fresh or external data, like current prices. The third is structured output with a guaranteed shape, meaning a JSON object with particular fields. The fourth is calling a system you already have, such as a database or an internal API. A project with any of these is a fit for tools.